**I've been reading the oncall-kit weather-week example, and I think the routine wakes up every 10 minutes but doesn't do the full work every time. Have I got that right?**

Yes. In the fictional `weather-week.md` example in anthropics/oncall-kit, the weather routine, a recurring status check for a checkout on-call channel, fires every 10 minutes. A cadence guard then decides whether a full cycle is due. Its target gap is 60 minutes when things are quiet and 20 minutes while an incident is open. When the last full cycle was more recent than that gap, the routine exits early:

```
Tue 13:40  cadence guard: quiet, target 60m, last full cycle 30m ago · early-exit
```

Later in the same log, once the incident INC-371 is declared, the target gap drops to 20 minutes while it stays open.